**How do I find out that the model my Claude Code script requests is deprecated?**

*I run `claude -p` from scripts, and a few of my agents pin a model in their frontmatter. I'd like some notice when a model goes stale rather than discovering it by accident.*

Watch stderr. Claude Code 2.1.183 (June 19, 2026) added a warning for two situations: the requested model is deprecated, or it has been automatically updated to a newer model. In print mode (`-p`) that warning is written to stderr, so a script that captures only stdout won't record it. The release also extended the warning to models set in agent frontmatter, which covers your pinned agents.